To stop batch processing and file upload on one workspace of Claude Platform on AWS without taking away synchronous inference, write an IAM statement with `"Effect": "Deny"` and point it at that workspace's ARN. The ARN has this format:

```text
arn:aws:aws-external-anthropic:{region}:{account-id}:workspace/{workspace-id}
```

Ordinary Messages requests keep working for a principal that is otherwise allowed to send them, while attempts to create a batch or upload a file in that workspace are refused. The actions to list in the statement are `aws-external-anthropic:CreateFile` for uploads and `aws-external-anthropic:CreateBatchInference` for batches.